**Worked example: a downtime export fails to arrive**

Suppose the morning-plant-pulse skill, part of Anthropic's Claude for Manufacturing plugin, runs for production day Aug 31 and the downtime export is missing. The day is stored with `data_complete: false`, and the effects show across the skill's dashboard, the Operations Command Center.

**On the Today panel**, the freshness banner lists the missing export as its first row, with a `--critical` or `--warn` pill. The banner sits right under any safety block, or at the top when there is none, and states the problem in one sentence: "Downtime export did not land. Availability, OEE and downtime are not computed for Aug 31."

**On the Trend charts**, the line breaks at Aug 31. The same happens for a day that has no record and for a null metric. The point is never drawn at zero, and the line is never interpolated across it. The charts are inline SVG built in code, with `--accent` for the measured series, `--line` for gridlines and `--warn` for a partial day's marker.

**In the table under each chart**, which repeats the plotted values so they can be checked against the figures block, a gap reads "not computed" or "no run for this day". The reason comes from the record's `gaps`.

**In the week-over-week movers**, Aug 31 is left out, since movers use `data_complete` records only. They compare the seven production days ending on the report day with the seven before, for output against plan, OEE by component, downtime minutes and scrap dollars. Each mover discloses how many days support each side, in the form "5 of 7 days".